**"Prompting Claude Opus 5.6"**

Anthropic's "Prompting Claude Opus 5.6" page describes what to change in your prompts for that model. It goes with a step that belongs to every migration to Claude Opus 5.6: review your prompts. The step is not limited to older models. Developers whose Messages API code runs on Claude Opus 5.5, the model just before it in the Opus line, are asked to review their prompts too.